With just one version of a Claude app being measured, there is no edit to describe, so an eval from `/claude-api build-eval` needs no rationale, diff or snapshots yet. The runner's scores file and transcript folder, `results.jsonl` and `traces/`, are the whole job. That changes when a second version arrives as `v1/`, whether a developer creates it manually or `/claude-api hillclimb` does. From then on `change.md`, `change.patch` and the `<name>.before.<ext>` + `<name>.<ext>` pairs are expected, and leaving them out yields an empty Harness Changes panel with no error.